**Long-running bash commands: backgrounded, not killed**

Killing a bash command that ran for a long time stopped being Claude Code's response in version 2.0.19. From that release, Anthropic's agentic coding tool auto-backgrounds such a command, sending it to the background on its own. Users who want to adjust this behavior can customize it with one variable:

```
BASH_DEFAULT_TIMEOUT_MS
```